Roughly 500 sub-transactions is the dividing line between daily and monthly aggregation when Claude proposes TRES Finance rollup rules. A group above that count is treated as high-frequency and gets the DAY interval, so it collapses into one entry per day. A group that does not exceed it gets MONTH. The threshold is approximate and belongs to the analysis strategy of the tres-rollup-rules skill, shipped in the TRES Finance plugin for Claude Code.